**Three ways to get a 404 from the user profile header**

*Our Enterprise Admin API key can read user-profile messages, yet some reads still 404. What am I getting wrong with the header?*

On Claude Platform, with a key that can read such messages through the Safety Cases API (beta), `anthropic-user-profile-id` has to match each flagged message. Only some Enterprise Admin API keys, in some organizations, have this ability. Any of these mistakes returns a 404 error:

1. The message has a user profile and you sent no ID.
2. The message has a user profile and you sent a different profile's ID.
3. The message has no user profile and you sent an ID anyway.

Decide per read: send the message's own user profile ID when it has one, and omit the header otherwise.